**`list_testruns` as the entry point**

`list_testruns` is the TestDino tool for finding the relevant automated test run. The `testdino-runs` skill, part of the TestDino plugin in the GitHub repository anthropics/claude-plugins-community, tells Claude to use it first when the user does not already know the exact run ID or counter. In the skill's preferred flow it comes just before `get_run_details`, the tool for one specific run.